**Postponing the move away from the old schema field**

A team can't yet rewrite a service that sends its JSON schema to the Claude API in the deprecated `output_format` field. Sent by itself, that field draws a 400 error. The service can keep the field working in the meantime by adding a beta header named `structured-outputs-2025-11-13` to each such request. The field stays deprecated, and the recommended migration is to move the schema to `output_config.format`.